**Q: So I went through onboarding in the Claude for Financial Advisors plugin, then opened my CAISey history and found a thread about interval funds that I never started. Was I supposed to be told about that?**

Yes. During onboarding, once CAIS is connected, Claude asks CAISey, CAIS's assistant, a sample question about interval funds, and that question opens its own thread. The plugin's CAIS onboarding rules tell Claude to say two things: that it asked CAISey, and that the question is now one of the advisor's own threads in their CAISey history. The purpose is to make sure that a thread the advisor doesn't remember opening is no surprise when they find it there.